**How an MCP client states who it is and what it speaks**

To list tools on a protected Model Context Protocol (MCP) server under version 2026-07-28, a client identifies itself inside the JSON-RPC body, in `params._meta`:

```json
"_meta": {
  "io.modelcontextprotocol/protocolVersion": "2026-07-28",
  "io.modelcontextprotocol/clientInfo": {
    "name": "ExampleClient",
    "version": "1.0.0"
  },
  "io.modelcontextprotocol/clientCapabilities": {}
}
```

The body travels in a `POST /mcp` request with five headers besides `Host`. They are `Authorization: Bearer <token>` for the OAuth access token, `Content-Type: application/json`, `Accept: application/json, text/event-stream`, `MCP-Protocol-Version: 2026-07-28` and `Mcp-Method: tools/list`. Together these parts make up an authenticated MCP request.